An analyst tracking food-delivery companies wants to know whether a firm's internal coding agent was a one-quarter experiment or something management meant to keep funding. For Delivery Hero, the Claude customer story gives a direct signal. Rodrigue Schäfer, Vice President of Platform at Delivery Hero, was set to expand the team behind Herogen and to raise its year-end ambitions significantly. Herogen is the company's autonomous software delivery agent, built on Claude Opus 4.5 as its primary coding model. It started as a self-funded virtual team of one principal engineer and two staff engineers. It then finished Q1 2026 at 18 times its original goal of 100 merged pull requests. The planned expansion of staff and targets followed that result.